**A script that pauses, edits and unpauses a deployment**

Consider a script on Claude Models on Google Cloud (Anthropic managed) that pauses a deployment, changes it, and then unpauses it. Its three calls are checked against three distinct IAM permissions:

```
POST /v1/deployments/{deployment_id}/pause
POST /v1/deployments/{deployment_id}
POST /v1/deployments/{deployment_id}/unpause
```

Running the script with the predefined User or Admin role satisfies every check. The permissions, call by call, are `deployments.pause`, `deployments.update` and `deployments.unpause`, so the pause permission by itself does not authorize the final step.